**Community** is the label that a published MCP connector carries by default in the Claude directory shared by claude.ai, the Claude desktop and mobile apps, and Cowork. Anthropic scans each connector submission automatically and, by default, approves it as a Community connector. The listing goes live when someone who can edit it selects **Publish** in the developer portal, and from then on it normally appears under this label.